**Create Bundle Domain endpoint (Claude Tag, Claude API beta)**

Create Bundle Domain is one of the Claude Tag organization endpoints in the Claude API. It adds a Bundle Domain, a network rule that allows or blocks requests in the sessions that can use a Bundle. The call is a POST, and `$BUNDLE_ID` in the path is the Bundle's identifier, which starts with `capp_`.

```
POST https://api.anthropic.com/v1/organizations/claude_tag/bundles/$BUNDLE_ID/domains
```

In an Anthropic-hosted environment, the rule does not apply to Claude's fetch tool or to API requests and Git operations on GitHub.